A developer at a travel-booking startup writes error handling for an itinerary agent on Claude Managed Agents. The agent is fixed to one serving geography through its `model` object:

```json
{"id": "claude-opus-5-6", "inference_geo": "us"}
```

Since the agent saved without complaint, she plans to treat the geography as settled and handle related failures only in her setup script.

A successful save is only the first check. The `inference_geo` pin is validated against `allowed_inference_geos`, the workspace's allowlist of geographies, at three stages: when the agent is saved, when a session is created from it, and on every turn that the session serves. A session is one stateful interaction with the agent and can span many turns.

Her runtime code therefore needs to handle a rejected pin too, both where it creates sessions and where it continues them. If the allowlist stops including `"us"`, new sessions can't be created and running sessions refuse further turns.